**Before deploying a Claude Platform MCP tunnel on managed Kubernetes, is there a quick check for whether Service IPs will pass the proxy's address filter?**

Run this:

```bash
kubectl get svc kubernetes -n default -o jsonpath='{.spec.clusterIP}'
```

Compare the result with the RFC1918 ranges that the proxy dials by default (`10.0.0.0/8`, `172.16.0.0/12`, `192.168.0.0/16`). Some managed distributions allocate the Service CIDR outside them. If the address you get back falls outside, look up your cluster's Service CIDR and add it to `upstream.allowed_ips` in the proxy config. Setting that key replaces the default ranges, so include the private ones your other upstream MCP servers need. Otherwise the default proxy logs `IP validation failed: <ip> is not a private address` for such upstreams. MCP tunnels on Claude Platform are in research preview.